"Not available" is one reason for leaving a lever (a latency change) out of a measured latency search on a Claude API workload, and it needs confirmation. The check is made on the lever's current documentation page, freshly fetched, and never on a cached platform availability table alone. The reason is that skipping a lever is the one decision the eval never gets to correct.